**One runaway session disrupts the rest**

Jonas left a Claude Code session working on a flaky test suite, and it got stuck repeating the same requests. Soon his teammates reported this error:

```text
proxy unavailable: the Anthropic API could not be reached
```

Their administrator found nothing wrong with the network path from the self-hosted Agent Proxy to the Anthropic API.

Load is another cause of this error. When the sessions behind an organization's proxies send an unusually high number of requests, Anthropic can refuse the Agent Proxy's calls. A session caught in a loop is one way to produce that volume. The remedy is to stop the session responsible, so Jonas or the administrator should end the looping session.